Not every project has to extract a token from a refusal and pass it along by hand. When a plain retry on another Claude model is the whole requirement, with no special logic of your own, Claude Platform can apply the cache discount known as fallback credit (a Messages API beta) automatically. The two options that do so are client-side fallback and server-side fallback, and either is preferable to manual redemption in that case.